An online marketplace ran a large job rewriting product descriptions with Claude. Requests eventually stopped as expected, but the spend had gone past the monthly ceiling that the engineering manager configured, and she suspects a billing bug.

This is expected behavior on Claude Platform on AWS. Spend is calculated at list prices, and it can take about 2 hours to reflect recent usage. During that lag, usage can run beyond a spend limit you set yourself, or beyond the usage tier's monthly spend cap, before requests begin to fail. The overshoot is billed.

A limit therefore isn't an exact stopping point for fast, heavy jobs. For the next run she sets the limit at `platform.claude.com/spending/spend-limits` lower than her true budget, leaving room for roughly 2 hours of the job's usage.